"All tokens revoked unexpectedly" is a debugging symptom covered in the Zoom plugin's OAuth token lifecycle guide. The guide names the cause as the user either re-authorizing the app or removing it. Its solution has two parts: the app detects 401 errors (Unauthorized) and 4741 errors ("Token has been revoked"), and it then prompts the user to re-authorize.